**`this session is in plan mode` and `this session runs in the background`**

These two reasons in Claude Code's `Stopped watching` line point to the state of the session that ran the watch, which is Claude's ongoing work on a pull request after `/ship` or `/steward`. For `this session is in plan mode`, leave plan mode, then type the command that the line gives. For `this session runs in the background`, open a new terminal in the checkout that holds the branch, run `claude`, and type the line's command there.